**Three kinds of upload, one chat request**

A beekeeping app stores hive photos, equipment manuals and honey-yield data, and the developer wants Claude to use any of them without resending the content each time. The Files API fits: it is available on every Claude model, and each upload returns a `file_id` that later Messages API requests can point to.

A request carries the `file_id` in a content block of type `document`, `image` or `container_upload`. The app has to pick the block according to what the file is. A hive photo goes in an `image` block; placing it in a `document` block returns a 400 invalid file type error.

A `file_id` reference works on any model that supports that file type. All current Claude models support images, while model support for PDFs and for other file types used with the code execution tool should be checked separately.